Each entry in `error.details.failed_checks` is a problem found when the Admin API's activate request checks External Storage (customer-owned storage for Enterprise Frontier Safeguards, beta). On Amazon S3, entries are objects with `check`, `role`, and `message`; fix them all and call activate again, apart from `already_registered`, which has a separate fix. On Google Cloud Storage, do what every `message` says, wait 10 minutes if you applied the setup again, then resend. If a Google Cloud Storage `message` tells you to create new External Storage, activate the new one instead.